**`parent_agent_id` on subagent session messages**

`parent_agent_id` is a field on subagent session messages in the Claude Agent SDK for TypeScript. Version 0.3.202 added it for building agent trees of depth 2 or more from disk-persisted metadata. Version 0.3.217 later stopped subagents from spawning nested subagents by default, with `CLAUDE_CODE_MAX_SUBAGENT_SPAWN_DEPTH` as the setting that allows deeper nesting.